**Rollout memo: which Claude products the Compliance API can show us**

To: platform team
Subject: session visibility before we widen our Claude Enterprise rollout

The Compliance API has two session endpoint families, and our existing Compliance Access Key with `read:compliance_user_data` works for both. The local family returns sessions that people run on their machines or in Claude add-ins while signed in with a Claude Enterprise account. The remote family returns Cowork sessions in the cloud, Claude Tag sessions started in Slack, and sessions in the new projects experience.

**Stable coverage:** Cowork, Claude Code, Claude for Microsoft 365.

**Beta coverage:** Claude Science; the Claude add-ins for Google Docs, Google Sheets and Google Slides; Claude in Chrome; Claude Tag; the new projects experience.

**Gap 1: Claude Code in the cloud.** Both families skip Claude Code cloud sessions, apart from those that belong to a project in the new projects experience. This carries over to automation. A Claude Code cloud scheduled task produces a Claude Code cloud session on each run, so we should usually expect no transcript, though a run inside such a project can be returned (the `project_ids[]` filter applies there). Cowork scheduled tasks that run in the cloud are visible: each run is a remote session with the task's owner, and its `scheduled_task_id` points to the task.

**Gap 2: our API-key services.** The session, chat, message and file endpoints are limited to Claude Enterprise content. Claude Console workloads and Claude API workloads that authenticate with an API key surface administrative and resource events in the Activity Feed, the Compliance API's event log, without prompts or responses. A flagged message that the Safety Cases API returns is the only exception.